**Which package does Ruby code need before it can create agents and sessions?**

Before a Ruby script can create Claude Managed Agents environments, agents or sessions, the SDK has to be installed on the machine and then loaded by the script. Both steps use the same lowercase word. The shell command fetches the package, and the first line of the script pulls it in:

```bash
gem install anthropic
```

```ruby
require "anthropic"
```

The package behind both lines is the `anthropic` gem, the Ruby SDK for Claude Managed Agents.